**Briefing: how the Pitch Agent's pitch-deck skill handles a market definition slide**

*Where the guidance lives.* The Pitch Agent plugin in Anthropic's GitHub repository anthropics/financial-services has a pitch-deck skill with a reference file named `slide-templates.md`, the Content Mapping Reference. It covers the mapping of source data to pitch deck template sections and is written to apply to any template design.

*What Claude looks for on the slide.* Before adding content, Claude scans this slide, like every other, for the places content can go. Those places are title or header placeholders, areas for a subtitle or definition, and the main content boxes, some of which have label sidebars. The scan also covers table placeholders, spaces for charts or other visuals, callout boxes for key metrics, the footnote/source bar along the bottom, and the logo placeholder, which usually sits at the top right.

*What the slide typically holds.* A market definition slide usually has four parts:

- the segments inside the scope, shown with examples or key players
- the segments outside the scope, shown with examples
- the text that defines the market
- a rationale that justifies the scope

Included and excluded segments are parallel sections, so their formatting should match.

*How the result is checked.* The reference poses three verification questions for this slide type:

1. "Does every segment have the appropriate symbol (✓ for included, × for excluded)?"
2. "Are key players correctly assigned to segments?"
3. "Does the definition match the source methodology?"